**`claude_code_team_memory_updated`**

`claude_code_team_memory_updated` is an activity type in the Claude Compliance API feed (`GET /v1/compliance/activities`). It records that Claude Code team memory shared with the organization was updated. The object has a required boolean, `deleted_all`, which is true when the entire team memory store for that scope was deleted in one request. A required `actor` field is also part of the object.